After risk detection in self-hosted Claude Managed Agents reports a risky act in a session (a finding), you can hand its fix to Claude Desktop or to Claude Code in the terminal, unless the fix pauses an agent or changes a memory. The prompt that's sent makes three requests of Claude Code: verify the finding, suggest the smallest change, and hold until you approve. To send it, use **Open in** under **Fix with Claude Code**.